**Dreaming session: follow-up steps after it runs**

A dreaming session takes the fragmented content of a Claude Managed Agents memory store (beta) and consolidates it. The result goes into a separate output store that is newly created, and the original store is left exactly as it was. Two steps remain for the developer afterward. First, switch sessions over so that they use the output store. Second, retire the original, either by archiving it (one-way, leaving it read-only) or by deleting it, which permanently removes its memories and versions.